One CPU and no connection to the internet are two constraints to keep in mind when asking Claude to crunch a large file server-side. The same environment offers 5 GiB of RAM and 5 GiB of disk, and its interpreter is Python 3.11. A job that needs more storage than that, or that has to call an outside service, does not fit. These figures describe the isolated container used by the code execution tool in the Claude API.